**Timeline: Tennr's offer portal and Claude Tag, 2026**

Tennr is a patient orchestration platform. It helps providers get patients into the right care setting faster by automating intake, documentation, authorization, and scheduling work. Claude Tag is Anthropic's beta product that brings Claude into Slack as a teammate.

**July 2026.** Tennr launched recruiting.tennr.com, an internal offer presentation portal built in Claude Code, and made Claude Tag its primary maintainer through a dedicated Slack channel. Recruiters, People team members, hiring managers, and RevOps began @-mentioning Claude in plain language; Claude shipped the code change, deployed it, and reported back.

**Over roughly a month.** The team shipped 15+ tickets this way. They included a benefits deep-dive section built from an uploaded PDF one-pager, a "Sign your offer here" banner linking to Dropbox Sign, target bonus fields, and self-service admin controls. Claude locked down a publicly exposed copy API on the day it was flagged and fixed an Ashby import bug that kept resetting equity on live offers. When another bug briefly showed candidates their variable comp incorrectly, Claude posted a channel-wide notice without being asked.

**Along the way.** The team taught Claude its conventions in the channel: an emoji status legend and a ticket format with numbered tickets, requester, commit link, screenshots, and a live test link. Recruiters got production changes back within the hour.

**September 14, 2026.** Anthropic published "How healthcare organizations use Claude Tag," covering Insight Health, Tennr, and Medallion. It quoted Abe Griffiths, Tennr's VP of Business Operations and Strategy: "Claude Tag is what makes internal tooling viable at all."

**October 1, 2026.** This was the stated expiry of the credits that article announced: $25,000 for Enterprise organizations that activated Claude Tag and linked it to GitHub, and $2,500 for Team organizations with 10+ seats.